**Q: I want to see Claude's step-by-step reasoning, but my app also calls tools over several steps. Do the cookbook examples handle that combination, or only plain prompts?**

The combination has its own recipe. The feature you're describing is extended thinking, and Alex Albert wrote two Claude Cookbook recipes on it, both dated February 2025 and available at platform.claude.com/cookbook. "Extended thinking" is the general one: it uses the feature for transparent step-by-step reasoning and includes budget management. "Extended thinking with tool use" is the one for your app, because it combines extended thinking with tools to give transparent reasoning during multi-step workflows. The first is tagged Thinking, and the second is tagged both Thinking and Tools.